Tax season brings a bookkeeping startup its heaviest weeks. To get through them, the company holds a Priority Tier commitment on Claude Haiku 4.5, the model that answers client questions in its app. The engineering lead has scheduled the switch to Claude Haiku 5.5 for February and assumed the commitment would follow the new model.

That assumption is wrong. Priority Tier is not supported on Claude Haiku 5.5, so a commitment made on Claude Haiku 4.5 does not carry over when requests start naming `claude-haiku-5-5`. An organization in this position has to plan capacity for Claude Haiku 5.5 separately.

For the lead, that makes two work items. One is the Messages API code migration: the new model ID and request changes. The other is a capacity plan for the busy weeks that does not count on Priority Tier.